**Four multi-agent notebooks for Claude Managed Agents, compared**

The anthropics/claude-cookbooks repository has four tutorials in which several agents or models share a job on Claude Managed Agents, Anthropic's hosted agent runtime. They differ in who does the work and in what is being taught.

| Notebook | Arrangement | Scenario |
| --- | --- | --- |
| `CMA_coordinate_specialist_team.ipynb` | Coordinator with three specialists | Sales proposal |
| `CMA_watch_subagents_live.ipynb` | Team observed in real time | Curriculum planning |
| `CMA_plan_big_execute_small.ipynb` | Frontier orchestrator with cheap parallel workers | Token-heavy web reading |
| `CMA_consult_an_advisor.ipynb` | Mid-tier agent with a stronger model | Consultation mid-turn |

The coordinate notebook uses the `multiagent` coordinator config. Its web-search researcher, file-reading librarian and rules-based pricer each have a scoped toolset, and the notebook explains why per-role scoping matters. It covers the `thread_created` and `thread_message_received` events, plus an `advisor` roster entry that the coordinator consults before it writes.

Those shapes are reused by the watch notebook, which adds per-thread `event_deltas` for live subagent text, `initial_events` on session create, per-agent model `effort` as a cost lever, and versionless `agents.update`.

Economics is the subject of the plan-big notebook. The orchestrated team is measured against a rigor-matched control in which a frontier model works solo. Each thread is metered with `usage.list_cost`, and a session `budget` is the guardrail on fan-out.

In the advisor notebook, the stronger model is an entry in `multiagent.agents`:

```json
{"type": "advisor"}
```

It covers the lifecycle of the `anthropic.advisor` thread on the primary stream, the cost of each consultation as read from that thread's `usage`, and the redacted delivery arm.